**Cache numbers that shifted after a release**

The team behind a real-estate research agent watches its caching figures closely. In one release they switched on two Claude Platform features, one to clear material from long sessions and one to look up tools, and afterward the figures looked different.

Both features are reasonable suspects. The first is Context Editing, which has an effect on the prompt cache. The second is Tool Search, which interacts with the cache. Neither one is neutral for caching, so an app that relies on caching should account for both when enabling them.

To separate the two, the team can enable one feature at a time and compare results. The documentation on platform.claude.com treats each case: the Context Editing page describes the effect on the prompt cache, and the Tool Search page describes the cache interaction along with setup and when to use it.